**I'm a developer, not an admin, and my manager asked me to get our Claude org set up for HIPAA. Can I do it from my login?**

Probably not. The **HIPAA compliance** card in the Claude Console is shown to organization admins who hold the HIPAA management permission. It lives on the Data privacy page, at `platform.claude.com/data-controls/privacy`.

If your organization is eligible but you can't open that page or find the option, ask an organization admin to complete the steps. From the card, the admin reviews and executes Anthropic's standard Business Associate Agreement (BAA), and whoever accepts must be an authorized legal representative of the organization. Tell them up front that enablement is permanent: after HIPAA readiness is on, an administrator can't disable it.